`marketplace_manager_role_assigned` and `marketplace_manager_role_unassigned` are a pair of activity types returned by the Claude Compliance API endpoint `GET /v1/compliance/activities`. The first records that an admin allowed an RBAC custom role to manage an organization plugin marketplace. The second records that an admin stopped such a role from managing it. Each of them carries `marketplace_id`, the tagged ID of the marketplace, and `role_id`, which identifies the role.